To decide which technical debt needs fixing before the next release, which can wait a sprint or proceed alongside feature development, and which is acceptable to carry, a Launch stage founder first needs an audit of the minimum viable product (MVP) codebase. Anthropic's "The Founder's Playbook: Building an AI-Native Startup" assigns that audit to Claude Code, which returns a prioritized list covering refactoring candidates, gaps in test coverage and structural weaknesses. The guide then has the founder pass the list to Claude for triage and sequencing.